Lena, a regional sales rep, expects her buyer to push on price and integration. She wants to know what discount is normal, whether slow deals tend to die, and which colleague has been here before.

A deal preparation artifact from Claude, a brief built from her connected CRM, can answer these questions. It can show sales cycle length, average discount, main objections and win rate by cycle length. In one example covering 9 comparable healthcare deals, wins averaged an 87-day cycle and a 12% discount, while losses ran 110+ days with price as the primary objection. Deals that reached contract within 90 days had a 75% win rate, versus 33% for longer cycles. The brief also includes a deal-by-deal breakdown, names of reps behind the wins, and excerpts from CRM notes showing how buyer concerns surfaced.